A clinic's purchasing assistant, Daniel, keeps a supplier spreadsheet, blank contracts and new suppliers' details on his computer. He wants Claude to read them where they are, and he doesn't know how to point Claude at them.

Cowork, a workspace in Claude, gets local file access through a folder that the user chooses. The setup has three steps:

1. Download Claude Desktop and start a Cowork session.
2. Select **Work in a folder** in the chat bar.
3. Choose the folder that holds the relevant files.

For vendor onboarding, that folder should contain the vendor tracker, the contract templates and the vendor details. Once Daniel has picked it, Claude reaches the files through the Claude Desktop app while the app is open, and the files it uses are processed on Anthropic's servers.